An onboarding job that invites people to a Claude Enterprise organization in the `managed` role needs more permission than one that invites plain `user` members without groups. Both jobs send `POST /v1/organizations/invites` and authenticate with an Enterprise Admin API key. The key for either job has to carry the member-writing scope, `write:members`. The job that sets `role` to `managed` requires a second scope on that key, `write:rbac_groups`.